**Recipe: a first tool search request in Python**

*Goal:* let Claude find a tool by searching instead of seeing every definition up front.

*Ingredients:* the Python SDK for the Claude API, one tool search tool and two tools to defer.

```python
client = anthropic.Anthropic()

response = client.messages.create(
    model="claude-opus-5-6",
    max_tokens=2048,
    messages=[{"role": "user", "content": "What is the weather in San Francisco?"}],
    tools=[
        {"type": "tool_search_tool_regex_20251119", "name": "tool_search_tool_regex"},
        {
            "name": "get_weather",
            "description": "Get the weather at a specific location",
            "input_schema": {
                "type": "object",
                "properties": {"location": {"type": "string"}},
                "required": ["location"],
            },
            "defer_loading": True,
        },
        {
            "name": "search_files",
            "description": "Search through files in the workspace",
            "input_schema": {
                "type": "object",
                "properties": {"query": {"type": "string"}},
                "required": ["query"],
            },
            "defer_loading": True,
        },
    ],
)

print(response)
```

*Before running it,* notice that the first entry carries no `defer_loading` key. A request needs at least one non-deferred tool, a role normally filled by the tool search tool. Here it is the only non-deferred entry, so it is the only tool in Claude's context at the start.

*Result:* `claude-opus-5-6` searches the catalog, discovers `get_weather` and calls it. The response stops with `stop_reason: "tool_use"`. Finish the exchange by running `get_weather` in your application and returning a `tool_result`, as with any other tool call.

*Substitutions:* other Opus models that support tool search are `claude-opus-5-5`, `claude-opus-5`, `claude-opus-4-8`, `claude-opus-4-7`, `claude-opus-4-6` and `claude-opus-4-5-20251101`. On the Sonnet side, the supported IDs are `claude-sonnet-5-6`, `claude-sonnet-5-5`, `claude-sonnet-5` and `claude-sonnet-4-6`.